The Claude for Manufacturing `onboarding` skill has 12 steps. Step 1 is the systems interview and connector test, and Step 2 a bulk document drop. Step 3 confirms export-folder and dropped files one at a time. Step 4 is the time interview, cross-checking a shared event for clock skew. Steps 5–9 cover vocabulary, sites, capability and machining data, standards and templates. Step 10 shows commercial rates, internal-use only, once for a yes. Step 11 shows the profile, writes it on approval, renders the config page and gives the gaps list. Step 12 reports connector options for every named system outside the four supported ones.